# Runbook: replacing an MCP OAuth credential and retiring its agent

**Scope:** Claude Models on Google Cloud (Anthropic managed). A vault holds credentials, and this procedure swaps one stored MCP OAuth credential for a new one. Run it as `roles/claude.user` or `roles/claude.admin`, granted on the Google Cloud project. `roles/claude.viewer` can complete step 1 only, and later steps return HTTP 403.

1. **Find the credential.** List vaults with `GET /v1/vaults` (`vaults.list`). Then use `vaults.get` to read the vault (`GET /v1/vaults/{vault_id}`), list its credentials (`GET /v1/vaults/{vault_id}/credentials`) or read a single one. Don't plan to copy the old secret from these responses, because the platform never returns a credential's secret fields.

2. **Add the replacement.** Call `POST /v1/vaults/{vault_id}/credentials`. The permission is `vaults.update`, not `vaults.create`, which covers only `POST /v1/vaults`. To change the existing credential instead, call `POST /v1/vaults/{vault_id}/credentials/{credential_id}`, also under `vaults.update`.

3. **Check it.** Call `POST /v1/vaults/{vault_id}/credentials/{credential_id}/mcp_oauth_validate`, which needs `vaults.verify`.

4. **Retire the old credential.** Archive it with `POST /v1/vaults/{vault_id}/credentials/{credential_id}/archive` (`vaults.archive`), or delete it with `DELETE /v1/vaults/{vault_id}/credentials/{credential_id}` (`vaults.update`).

5. **Retire the vault if it is no longer needed.** `vaults.archive` also authorizes `POST /v1/vaults/{vault_id}/archive`. Removing the vault with `DELETE /v1/vaults/{vault_id}` is the only route under `vaults.delete`.

6. **Retire the agent if the integration is ending.** Call `POST /v1/agents/{agent_id}/archive` (`agents.archive`). Archiving is the only choice: unlike vaults, sessions and environments, which offer both `archive` and `delete`, agents can't be deleted. Their remaining permissions are `agents.create`, `agents.get`, `agents.list` and `agents.update`.